license, allowed-tools and metadata are the optional YAML frontmatter fields of a Claude skill, according to Anthropic's Complete Guide to Building Skills for Claude. The license field is for open-source skills, allowed-tools restricts tool access, and metadata holds custom fields such as author, version, mcp-server, category, tags, documentation and support.

```yaml
name: skill-name
description: [required description]
license: MIT # Optional: License for open-source
allowed-tools: "Bash(python:*) Bash(npm:*) WebFetch" # Optional: Restrict tool access
metadata: # Optional: Custom fields
  author: Company Name
  version: 1.0.0
  mcp-server: server-name
  category: productivity
  tags: [project-management, automation]
  documentation: https://example.com/docs
  support: support@example.com
```